Exactly one write scope on an Enterprise Admin API key makes its read counterpart unnecessary. Everywhere else in Claude Enterprise, a write or delete scope has to be joined by a read scope before the key can call read endpoints. The exception concerns the IP allowlist, whose endpoints are in beta: reading the list and replacing it are both covered by `write:ip_allowlist`.